**First response time in the TypeScript MCP client**

The first response from the TypeScript client in the Model Context Protocol (MCP) "Build an MCP client" tutorial might take up to 30 seconds to return. During that time the MCP server initializes, Claude processes the query, and tools are executed. The delay is normal, and the process should not be interrupted during this initial waiting period. Subsequent responses are typically faster.